**The Create Plugin response has several IDs in it and I keep mixing them up. Can I tell what's what by looking?**

The prefixes help. This excerpt of an example response from the Plugins API's `POST /v1/organizations/plugins` shows them:

```json
{
  "id": "plugin_01JyHfbRkZvD1gW7oTqXc3Ne",
  "latest_version_id": "pluginver_01KaZmQpRsTuVwXyZ2b4c6d8",
  "marketplace_id": "marketplace_01HxQ3v9KpZ2mTn8RwLc4Ys7",
  "served_version_id": "pluginver_01K9wPcHd4Rm2Tx8Vq6Ln3Sb"
}
```

Here `plugin_` marks the Plugin, `marketplace_` marks the marketplace it lives in, and `pluginver_` marks both the newest version and the version claude.ai serves to members. The creator's `user_id`, inside `created_by`, starts with `user_`, as in `user_01WxYzAbCdEfGhJkMnPqRsTu`. Only Claude Enterprise organizations can use this API, and not Claude Platform (Claude Console) organizations or those with HIPAA readiness enabled.